**Keeping Claude Opus 5 on as the advisor**

*We like the advice Claude Opus 5 gives. My understanding is that executors accept a range of advisors, so can Claude Fable 5.2 do the work while Claude Opus 5 advises?*

That pairing returns a 400 error. The range you remember belongs to a Claude Opus 5 executor: with the advisor tool, which is in beta, it accepts several advisors, including Claude Opus 5 and Claude Fable 5.1. A Claude Fable 5.2 executor has a list of two, Claude Fable 5.2 and Claude Mythos 5.2, and every other advisor is rejected.

Claude Mythos 5.2 is available only to organizations verified through Anthropic's verification programs. Without that verification, Claude Fable 5.2 is the advisor to name.